A startup founder whose team builds on Anthropic's products has a competitive worry: could a usage study produce a profile of what her company in particular is doing?

Clio, Anthropic's privacy-preserving analysis system, is not aimed at single customers when it is used for research or aggregate product-usage analysis. In that role, all of its insights focus on broad, aggregate patterns only, and it never analyzes the behavior of any specific individual or customer. The question Clio addresses in these runs is how the products are being used overall. A report on one founder or one company falls outside what it examines.

Her understanding should include one boundary. Anthropic uses a different version of Clio to improve its safety systems, and results from those safety-focused runs can be linked back to individual accounts. Only a small number of authorized staff can view them, under strict access controls.